**Once a chat has detoured through Claude Opus 5, is Claude Fable 5.1's earlier reasoning gone for good?**

It comes back, as long as your client keeps the history intact. When the conversation returns to Claude Fable 5.1 on the Claude API, every `thinking` block is read again: those from before the detour, the block that Claude Opus 5 wrote, and those created after the return. Observed through four turns, a Claude Fable 5.1 block created after the older model's turn was valid, and the chain of Claude Fable 5.1 blocks was unaffected by the other model's turn in between. If you send that same history to Claude Opus 5 again, exactly the Claude Fable 5.1 blocks are dropped for that call, and its own are kept.